**Skills in the Claude add-ins for Microsoft 365**

Claude for Excel, PowerPoint, Word, and Outlook are Microsoft 365 add-ins that can use the skills enabled in your Claude settings. A skill gives Claude specialized knowledge and workflows. In the add-ins, Claude applies relevant skills automatically: describe your task naturally and Claude recognizes when a skill applies, with no separate invocation needed. You can also choose one yourself by typing `/` in the add-in sidebar, which shows the available skills, for example `/debug` or `/deck-check`.